# Adapting the TypeScript workflow template to a new domain

A compact starting point for dynamic workflows in Claude Managed Agents (beta) is a `claude-opus-5-6` contract reviewer. A dynamic workflow is a program the agent writes to run many agents in phases, executed by the server as a background run.

```typescript
const agent = await client.beta.agents.create({
  name: "Contract Reviewer",
  model: "claude-opus-5-6",
  system: "You review contracts. When you're asked to review more than a few contracts, start a workflow run that reads them in parallel and combines the findings. Review one or two contracts yourself, without a run.",
  tools: [{
    type: "agent_toolset_20260401",
    default_config: { permission_policy: { type: "auto" } },
    configs: [{ name: "web_fetch", enabled: false }, { name: "web_search", enabled: false }],
  }],
  multiagent: { type: "multiagent_20261001", workflows: { type: "enabled" } },
});
```

Suppose the new agent grades lab reports.

**Rewrite:** `name` and `system`. The prompt is what tells the agent that a task calls for a run, so keep its two-part shape: start a run for a whole class's reports, and grade one or two without a run.

**Review:** `tools`. The template applies the `auto` permission policy to `agent_toolset_20260401` and disables `web_fetch` and `web_search` through `configs`. Decide whether those choices fit the new job.

**Keep:** `multiagent`. It lists no roster and no advisor, and workflows need neither. With `workflows.inline_agents` at its enabled default, the workflow can define its own agents. A roster or an advisor can also be configured in the same block.

Python takes the same fields as keyword arguments to `client.beta.agents.create()`. On Amazon Bedrock, `multiagent` accepts only the `coordinator` type, which cannot start runs.